**Q: I'm new to administering Claude on an Enterprise plan. Am I right that the admin permissions on a custom role get changed somewhere in the organization settings?**

Yes, that's correct. On Claude Enterprise plans, you edit custom roles in Organization settings > Roles, and a role's admin permissions are edited there too. Admin permissions are the part of a custom role that gives members access to specific administrative areas, such as billing or privacy, without making them an Owner. So if you want a role to cover billing, Organization settings > Roles is the place to make that change.